An engineering manager, Helen, reviews her team's Google Cloud bill and finds that the Claude Code spending is higher than she estimated. She had worked out her figures with Sonnet prices, and nobody on the team ever chose a model during setup.

The cause is the missing model pin. When Claude Code runs on Google Cloud's Agent Platform through Claude Models on Google Cloud (Google managed) and no primary model is pinned, its primary model is `claude-opus-5-5` and usage is billed at the Opus rate. Claude Opus models have a higher per-token price than Claude Sonnet models.

A pin fixes which model Claude Code uses. To set one, a developer runs `/setup-vertex` in Claude Code, which reopens the Google Vertex AI wizard, and pins a primary model that the project can invoke. The Model line of `/status` then shows the resolved model.